**The `advisor_tool_result` block**

`advisor_tool_result` is an input content block in the beta Messages API of the Claude API (`POST /v1/messages`). It requires `content` and `tool_use_id` and accepts an optional `cache_control`. Three kinds of `content` are valid: an `advisor_result` with a `text` string, an `advisor_redacted_result` with an `encrypted_content` string, and an `advisor_tool_result_error`. Both result kinds also take an optional `stop_reason`, a string or null.

```json
{
  "type": "advisor_tool_result",
  "tool_use_id": "srvtoolu_abc123",
  "content": {"type": "advisor_result", "text": "Check the edge cases first."}
}
```